**Self-test: predict the version that runs**

These exercises use the Anthropic Terraform provider and a Claude Managed Agents `anthropic_beta_agent` whose `multiagent_20261001` settings list the agents that a workflow can use:

```hcl
workflows = { enabled = { predefined_agents = [
  { agent = { id = anthropic_beta_agent.editor.id, version = 2 } },
  { agent = { id = anthropic_beta_agent.checker.id } },
  { agent = { id = anthropic_beta_agent.researcher.id, version = anthropic_beta_agent.researcher.version } },
] } }
```

Entries that name an agent have the form `{ agent = { id = ..., version = ... } }`, and `subagents.enabled.predefined_agents` uses the same form.

**1. The editor reaches version 5. Which version does the list use?** Version 2, because a literal `version` stays pinned.

**2. An apply changes the researcher. Does the list change?** Yes. The entry refers to the researcher's `version` attribute, so that apply updates the list too.

**3. The checker gets a new version and the list is untouched. What runs?** The version the entry already had. An `id`-only entry received the latest version when it was first applied and stays there.

**4. You insert a new entry at the top. What happens to the checker?** Its position changes, so it gets the latest version again. Removing an entry above it has the same effect.

**5. How does an agent delegate to copies of itself?** Through a `{ self = {} }` entry.

**6. The checker lists an `anthropic_skill` in its `skills` argument with no `version`. You edit one skill file and apply. Which skill version does it use?** The new one. That apply publishes a version, shown in `latest_version_id`, and a skill listed without `version` uses the latest. Omitting `version` thus behaves differently here than in exercise 3.